**Q: Internal link in a code comment. Problem for a claude-code-playground entry?**

It is. In anthropics/claude-code-playground, the pre-flight checklist (`_template/PREFLIGHT.md`), which contributors complete before opening a pull request, bans internal references anywhere in an entry. The banned items are internal codenames, go-links, internal hostnames or URLs, Slack links, and links to employee-only documents. "Anywhere" is spelled out as code, comments, prompts, screenshots and transcripts, so a comment gets no exception. The same applies to an internal hostname visible in a screenshot or a codename typed into a prompt. Remove each one before submitting, and if it is unclear whether something counts, the checklist's instruction is to stop and ask.